If you have lost track of a credential's ID, or want to audit everything a Claude Tag Bundle holds, fetch the Bundle's full set of credentials. The newest come first, those added elsewhere (claude.ai, for example) appear too, and the Python SDK pulls further pages automatically while you iterate. In the beta Claude Tag API, open only to Claude Enterprise organizations, the method is `list`:

```python
client = anthropic.Anthropic()

for credential in client.beta.organization.claude_tag.bundles.credentials.list(
    "capp_011CZkZjLP1cWxj5EtMmdgbq"
):
    print(credential.id, credential.display_name)
```